A QA tester reviews code that decides what to do when Claude finishes responding. The code handles three endings, a normal finish, a token limit and a stop sequence, and treats anything else as impossible. She suspects that assumption is wrong.

She is right for the beta Messages API of the Claude API. `BetaStopReason` has ten values:

```
BetaStopReason = "end_turn" or "max_tokens" or "stop_sequence" or 7 more
```

The three handled in the code are only part of the list. A related type, `BetaStopDetails`, is likewise a union of ten members, including `BetaRefusalStopDetails`, `BetaPauseStopDetails` and `BetaMaxTokensStopDetails`. The difference is that `BetaStopReason` is a set of string values, while `BetaStopDetails` is a union of types. Her bug report asks for handling of the seven remaining stop reasons.